A customer support director is running a round of staff interviews about ticket escalation, and the holiday rush means she may need to stop it for a week and pick it up later. She wants to know what she can control from Claude.

The Ontora connector includes tools for interview campaigns (groups of interviews around a shared topic) and their participants:

- Campaigns: `create_campaign`, `get_campaign`, `list_campaigns`, `pause_campaign`, `resume_campaign`
- Participants: `add_contacts`, `find_participants`
- Progress and content: `get_progress`, `get_campaign_coverage`, `get_interview_guide`, `list_campaign_conversations`

For her holiday break, `pause_campaign` and `resume_campaign` match the pausing and resuming of campaigns that Ontora's listing describes, and `get_progress` matches its progress tracking. If she launches a new round afterward, she should remember Ontora's warning that starting a campaign can send invitations to participants.